Perhaps you linked an AWS account, Google Cloud project, or Azure subscription while signed in to the wrong organization in Anthropic's Verification Portal, or you no longer want the link at all. You can't fix either situation yourself, and revoking verification access leaves the link in place. The route for a move or an unlink is your Anthropic account team or Anthropic support.